# Code Review: An Image Zoom Helper for claude-fable-5

The pull request adds a Python helper for a zoom tool, which crops and magnifies an image region when the model asks for it through the Claude API. The submitted draft:

```python
REGION_HINT = "Give the region as fractions between 0 and 1."

def fits(w, h):
    return w <= 2576 and h <= 2576
```

**Comment 1, on `REGION_HINT`.** Please ask for absolute pixel coordinates instead. Anthropic's vision coordinates guide recommends requesting pixel coordinates explicitly and advises against normalized 0–1 values.

**Comment 2, on `fits`.** This tests less than the guide's `resized_size()` reference implementation does. That version rounds each side up to a multiple of 28 before comparing it with the edge limit, and it also checks the visual token count, at one token per 28×28-pixel patch. As written, a 2576×2576 image would pass here, yet it costs 92 × 92 = 8464 tokens against the 4784 allowed for claude-fable-5. Suggested replacement:

```python
import math

MAX_EDGE = 2576
MAX_TOKENS = 4784

def fits(w: int, h: int) -> bool:
    return (
        math.ceil(w / 28) * 28 <= MAX_EDGE
        and math.ceil(h / 28) * 28 <= MAX_EDGE
        and math.ceil(w / 28) * math.ceil(h / 28) <= MAX_TOKENS
    )
```

These values belong to the high-resolution tier, which includes claude-fable-5 and claude-sonnet-5. A standard-tier model needs 1568 for both.

**Comment 3, on long sessions.** The description says users will zoom many times in one conversation. Every crop stays in the history, and a request may not exceed 32 MB. When many large images pile up, the Files API keeps the request payload small regardless of history length, so please evaluate it for this feature.